An instructional coach at an elementary school memorized the names of the 4Ds while taking AI Fluency for pK–12 Educators on Claude Academy, and he assumes that reciting them will be enough for the end-of-course test. The final Course Quiz asks for more than that: it covers what each of the 4Ds looks like in everyday classroom and school scenarios. His best preparation is to review each of the 4Ds as the course presents it and practice recognizing it in ordinary teaching and school situations. The quiz has 8 questions in total, and a score of 80% or higher passes.